Fields in the **Request higher limits** form for Claude Models on Google Cloud (Anthropic managed), found in the Claude Console, are as follows:

* **Which models?** selects the models that need higher limits.
* **Peak tokens per minute** has an **Input** and an **Output** value.
* **What are you building, and why do you need higher limits?** holds the use case, and any request for a higher monthly spend cap.
* **Expected monthly spend** takes a whole number of US dollars.
* **Contact email** takes one address for the reply.

Every field must be filled in.